After an afternoon spent drafting a renovation proposal with Claude, a building contractor has a finished piece of work and no address to send his client. He would rather pass along one link than an attachment. Docfarm, a plugin in the Claude marketplace, addresses this. According to its listing, a user builds web pages, slides, proposals or dashboards with Claude, and Docfarm converts that content into a secure, trackable link. The listing also says users can command Claude to generate documents into a permanent, shareable URL. With the plugin added, the contractor tells Claude to generate the proposal into such a URL and sends that address to the client. The trackable part refers to Docfarm's engagement data, such as who opens the link and total page views.